At a software company, team leads message the workspace administrator, Kenji, whenever someone needs a different role or a different kind of Claude seat. He would like those assignments to follow the groups that people already belong to in the company directory.

Group mappings in Claude Enterprise handle this. They are part of SCIM provisioning, the Enterprise plan feature that syncs members and groups from an identity provider. When Kenji enables group mappings, a sync is triggered and the full list of members and groups updates. From then on the mapping enforces roles and seat tiers for new and existing members alike, and they can't be overridden manually, so one-off exceptions by hand are no longer possible. Kenji should finish assigning all groups before saving, because any member not included in a role group mapping is removed from the organization.